A meeting-prep assistant writes its own recap of old discussion with a small helper function and swaps it in for the first forty messages. Right after each swap, requests to the Claude API start returning 400 errors. The assistant runs on Claude Sonnet 5.6, which has preserved thinking, so a change to earlier messages can invalidate the thinking that follows and fail the prefix check.

When application code writes the summary, or drops older turns with no summary at all, the developer has two choices: strip the thinking blocks from the turns that remain, or send `"drop_block"`. Every additional cut invalidates the kept turns' thinking once more, so cuts should be infrequent and large. If the bulk is really old tool results, context editing is the feature for clearing those instead.